`{type: "self"}` is the roster entry in Claude Managed Agents (beta) that refers to the coordinator itself. With it in `subagents.predefined_agents`, the coordinator, which is the agent that delegates work in a multiagent session, can spawn copies of itself. The entry carries no ID or version. A roster may contain at most one `self`, which is listed under the coordinator's own name, and no agent should be named `self`. In Python:

```python
multiagent={
    "type": "multiagent_20261001",
    "subagents": {"type": "enabled", "predefined_agents": [{"type": "self"}]},
}
```